A marketing-analytics product serves many client brands, and its signing service needs to know which brand an agent session belongs to before issuing an assertion for the model proxy. The app already writes a `brand_id` key into each session's metadata.

A self-hosted Claude Managed Agents server can pass that along when it uses `inference.provider: gateway` with `inference.credentials.supplier: oauth_exchange`. The setting `inference.credentials.assertion.forward_metadata` names the session metadata keys whose values the server sends to the assertion callback, the HTTP service that returns the signed assertion. It has no default. After the developer adds `brand_id`, the value arrives under `session.metadata` in the callback's request body.

Those values are whatever the API caller wrote, so a caller could name a different brand. The signing service should check `brand_id` against the company's own records before relying on it.